The default-plus-`admin` pair of `provider "anthropic"` blocks is how Anthropic's beta Terraform provider (`anthropics/anthropic`) handles organization resources and Managed Agents resources in a single configuration on the Claude API. The pattern applies when the workspace already exists. The second block carries `alias = "admin"`, `organization_id`, and a `profile` naming the organization-level `ant` CLI profile. The first block has no alias, and at a terminal it takes whichever `ant` profile is active, so that profile must be the workspace login.

```hcl
provider "anthropic" {
  organization_id = var.organization_id
}

provider "anthropic" {
  alias           = "admin"
  organization_id = var.organization_id
  profile         = "admin"
}
```